65,536 bytes is the largest key that the Claude Tag API (beta, Claude Enterprise organizations only) accepts in a Bundle credential. Anything bigger is refused with a `400` that carries no error code. Two fields share this ceiling. One is the unencrypted RSA key in PEM format that an `oauth2_jwt_bearer` credential takes as `private_key`, and the other is the `key` of a `gcp_service_account_key` credential.